**Q: Claude Opus 5.6 launched in December 2026, so it knows about things up to then?**

A: Don't count on it. Claude Opus 5.6 was released on December 21, 2026, but the dates that describe its knowledge are earlier.

The first is the reliable knowledge cutoff, defined as the date through which a Claude model's knowledge is most extensive and reliable. For Claude Opus 5.6 that is October 2026. The second is the training data cutoff, which is listed as a separate value and is also October 2026 for this model. When you judge what Claude Opus 5.6 is likely to know, go by October 2026 and not by the launch date.